An architecture firm built a floor-plan annotation tool for its own staff and restricted the Claude-account login to its Claude Console organization, so the app never went through review. Now clients want access, and the developer assumes that widening the audience is harmless.

It can interrupt the staff. Opening an organization-only Sign in with Claude (beta) OAuth app to other people can stop members from signing in until Anthropic approves it. Because Anthropic hasn't approved this app, the choice available under **Who can link** on the **Settings** tab is **Test users only**.

The order matters. First, add the members who most need uninterrupted access under **Test users**, a list that holds up to 10 people. Then save with **Test users only** selected. Finally, publish the app by submitting it for review. Test users can keep signing in while the review runs.